# Troubleshooting: Claude can't reach my computer after I closed Claude Desktop

**Applies to:** the unified Claude experience, where chat and Claude Cowork share one conversation (Pro, Max, and Ultra plans, plus Team and Enterprise plans with **Chat and Cowork unified** turned on).

**Situation:** A research task finished while you were away, but a task that works on your own machine needs you to keep the desktop app running.

**Cause:** More involved tasks run on in the cloud when you shut your laptop or navigate away, and the result appears in the conversation. Tasks that require files or apps on your computer are different, because they need Claude Desktop to stay open. Three capabilities depend on it:

- **Local files.** In Claude Desktop you can grant access to a folder so that Claude can read, organize, and create files in it.
- **The built-in browser.** This browser is part of Claude Desktop, and Claude uses it to open sites, read pages, click, and fill in forms. Claude can also browse with your own Chrome browser through Claude in Chrome.
- **Computer use.** With this feature Claude operates apps on your computer directly by clicking, typing, and navigating your screen.

**Fix:** Leave Claude Desktop open for the length of any task that touches a local folder, the built-in browser, or computer use.

**If computer use is still missing:** Check your plan. Pro, Max, and Ultra plans include it. On Team and Enterprise plans it's in beta for some organizations, and it works only after an Owner turns it on.

**For comparison:** "Research the top project management tools for small teams and write up a comparison" keeps running after you leave. "Organize my Downloads folder by file type and date" needs Claude Desktop open.